**Keeping a bad release from arriving automatically**

If a server is installed as `latest`, a release that gets compromised in the future can land on your computer through an auto-update. Fixing the install to one exact version closes that path. The same fix can work against you, because a flaw announced in that exact version stays on your machine until you choose to update. For a local Model Context Protocol (MCP) server, the practice is called pinning the version, and it should always come with a deliberate update routine that responds to security advisories.